Comparing cost served from the `us` region with cost served from the `global` region takes one grouping on the Claude API's beta Get Cost By Dimension endpoint: `group_by[]=inference_geo`. Each row then carries its region in `group.inference_geo`, a field that is otherwise left null. Some usage has no region set and comes back with null even when grouped. To select just that usage, filter with `inference_geos[]=not_available`.

```bash
curl -G https://api.anthropic.com/v1/organizations/analytics/cost \
    -H 'anthropic-version: 2026-10-21' \
    -H 'anthropic-beta: analytics-usage-cost-2026-08-24' \
    -H "Authorization: Bearer $ANTHROPIC_API_KEY" \
    -d 'starting_at=2026-09-01T00:00:00Z' \
    -d 'group_by[]=inference_geo'
```